Expiry limits when fallback credit can be used. In this Claude Platform beta (header `fallback-credit-2026-07-01`), a refusal can carry a credit token that lets a retry on another model pay the cache read price for tokens that the refused request read from cache. The token is valid for 5 minutes. A retry sent later than that gets no discount, and those tokens are billed at the fallback model's cache write price.